A pottery studio's website needs one simple thing from Claude: turn a teacher's bullet points into a class description. The Java developer must build a request, pick a model, read the reply and check why the reply ended, and she expects to hunt through four packages for those four jobs.

One package is enough. For a non-beta Messages request, sent through `client.messages()`, the Claude API Java SDK keeps all four types in `com.anthropic.models.messages`.

```java
import com.anthropic.models.messages.MessageCreateParams; // request type
import com.anthropic.models.messages.Model;
import com.anthropic.models.messages.Message;             // response type
import com.anthropic.models.messages.StopReason;
```

Her one point of care is `MessageCreateParams`, since `com.anthropic.models.beta.messages` defines a class with the same name for `client.beta().messages()`. The studio's feature uses the non-beta path, so the import shown above is the right one.